**Q: We've been configuring Claude Desktop on our cloud deployment with an MDM profile. Now that the Enterprise Admin Console exists, we have to migrate off MDM, right?**

No, you don't have to migrate. The Enterprise Admin Console, which Anthropic announced in beta on September 8, 2026, is optional, and both MDM profiles and bootstrap servers still work for Claude Desktop on third-party clouds. What the web console adds is another route: admins can manage the app from it without pushing an MDM profile or running a bootstrap server. Your team can keep its current MDM setup, or it can manage the deployment through the console.